Setting a workspace's **AWS region** to `us-east-2` is Anthropic's optional recommendation for avoiding network transfer costs on Claude Platform on AWS, and the region is fixed once set. Transfer matters because Anthropic reads and writes the customer's bucket from Anthropic's own regions. The cloud provider's bill also covers storage, reads, writes and key operations. Anthropic adds no fee of its own for the feature behind these charges, Enterprise Frontier Safeguards (beta).